# Experiment plan: comparing review prompts on Claude Sonnet 5

**Question.** Which prompt lets our Claude Sonnet 5 code reviewer report more of the real bugs in a change?

**Method.** Take a subset of the existing evals or test cases, run each variant against it, revise, and run again. Gains are validated on recall (the share of known bugs that were reported) or on F1 score (a combination of recall and precision, the share of reports that were correct).

**Variant A: baseline.** The current prompt, which asks for "important" problems.

**Variant B: coverage.** The recommended wording for Claude Sonnet 5, which asks for everything, uncertain and low-severity findings included, and leaves filtering to a later step:

```text
Report every issue you find, including ones you are uncertain about or consider low-severity. Do not filter for importance or confidence at this stage - a separate verification step will do that. Your goal here is coverage: it is better to surface a finding that later gets filtered out than to silently drop a real bug. For each finding, include your confidence level and an estimated severity so a downstream filter can rank them.
```

Our harness has no verification step yet. Variant B can still run, because this prompt does not need an actual second step, and moving confidence filtering away from the finding step often helps. Each finding arrives with a confidence level and an estimated severity that a downstream filter could rank by.

**Variant C: single pass with a concrete threshold.** Claude Sonnet 5 does its own filtering, but the qualitative word "important" gives way to a specific rule:

```text
report any bugs that could cause incorrect behavior, a test failure, or a misleading result; only omit nits like pure style or naming preferences.
```

**Output.** A recall or F1 score for each variant and each revision.